**Do I have to paste our channel's discussion into my message so Claude Tag knows what we're talking about? I assumed it starts from a blank slate.**

It doesn't start blank. Claude Tag can already read the channels it is in, so it begins its work from your team's context. If your team has been discussing a project in a channel where Claude Tag is present, it can read that discussion, much as a colleague in the same channel could. Keep the condition in mind: this applies to the channels Claude Tag is in. Ask for the work in the channel it belongs to, which also lets your colleagues see, correct and continue it.